Adapting a novel into a radio drama script is a long job, and a studio's pipeline regenerates the whole episode whenever the API cuts a request short on time. The developer would prefer to carry on from the interruption.

The pipeline's requests enable Resumable Messages, a beta of the Claude Messages API and the only setting in which `stop_reason` can be `server_timeout`. That value means the API ended the request at or before its server timeout, leaving only complete blocks in `content`.

The next step depends on the `type` of `stop_details.resumption`:

- With `available`, the pipeline resumes the turn using the token found in that object.
- With any other type, the response has no token, a case that Resumable Messages troubleshooting covers.

The pipeline reads the type before attempting to resume, and it marks the episode script as truncated in the meantime.